An empty or short list of skills from a Model Context Protocol (MCP) server does not prove that the server has nothing more to offer. When a catalog of Agent Skills is large, is generated, or cannot be enumerated for another reason, the server is permitted to return only part of it or none of it. This allowance applies to the enumeration method of the Skills Extension, `skills/list`, as accepted in SEP-2640, the proposal created on 2026-04-23. Later protocol changes appear in the current MCP specification, not in that proposal.